`SDKChatMessageType` is the Zoom Meeting SDK enum that gives a chat message's type. The Windows chat example in the partner-built Zoom plugin, found in Anthropic's knowledge-work-plugins repository, lists five values. One marks an invalid type, and the other four address everyone, a single person privately, a webinar panelist, or the waiting room. An app passes one of them to the message builder's `SetMessageType` method.

```cpp
enum SDKChatMessageType {
    SDKChatMessageType_To_None,              // Invalid
    SDKChatMessageType_To_All,               // To everyone
    SDKChatMessageType_To_Individual,        // Private message
    SDKChatMessageType_To_Individual_Panelist,  // Webinar panelist
    SDKChatMessageType_To_WaitingRoomUsers   // To waiting room
};
```